Seeing an approval event in a Claude Managed Agents session does not yet mean the call was approved, because the server can drop a confirmation that is still queued. For that reason the TypeScript reference custom tool loop (beta sessions API) acts only on processed confirmations and keeps the earliest one per `tool_use_id`, whoever sent it. The same test governs deduplication: an event's `id` is recorded as seen only after processing. The field that separates a queued `user.tool_confirmation` from a processed one is `processed_at`.

```typescript
if (event.processed_at) seen.add(event.id);
else if (event.type === "user.tool_confirmation") return; // only queued
```